**Q: Claude Code has started acting strangely, and I've piled on so much config over time that I can't guess what's responsible. Where do I even begin?**

Begin with `claude --safe-mode`, the first step for testing against a clean configuration. It opens a session with your customizations disabled, such as `CLAUDE.md`, skills, plugins, hooks, and MCP servers. Repeat whatever triggers the odd behavior.

If the problem disappears, the cause is one of the items safe mode turned off. Pinpoint it with the check for that kind of item: `/context` shows what loaded into the context window, `/mcp` shows servers and their connection status, and `/hooks` shows active hook configurations. If the problem persists in safe mode, move on to a session that uses none of your own configuration.